# Comparison: social-content-engine with and without Shopify

The social-content-engine skill in Anthropic's small-business plugin (GitHub repository anthropics/knowledge-work-plugins) can get product content for a post in two ways, depending on whether Shopify is connected.

| | Shopify connected | Shopify not connected |
|---|---|---|
| Photos | Taken from `images[].src` into design image slots | Uploaded from the owner's photo folder |
| Price | Taken from `variants[].price` into the caption or a price slot | Typed in |
| Other details | `title` fills the headline slot and caption subject, and `tags` and `product_type` group products into a theme | Whatever the brief states |

**With the connection.** Product photos, titles, descriptions and prices flow straight into design fields and captions. The skill's Shopify reference says this eliminates the two steps owners abandon on, which are hunting for a photo and retyping a price they then get wrong.

If a Shopify price is missing, the skill tells Claude to say so and ask the owner. Reusing the last price seen in an earlier session is ruled out, since prices change and the content calendar is long-lived.

**Without the connection.** The fallback is the owner's photo folder plus the contents of the brief. The skill calls this "a complete path" whose cost is an upload and a typed price. It carries one condition: the typed price needs confirming out loud with the owner before anything publishes.